**Q: Checking something: the client-review skill wants dated next steps at the end of every meeting, yes? And does it say anything about record-keeping?**

Yes on both. The notes in the client-review skill, from the meeting-prep-agent plugin in Anthropic's anthropics/financial-services repository, say to always end a client meeting with clear action items and next steps with dates. On records, they say to document the meeting notes and any changes to the IPS, the Investment Policy Statement that holds the client's target allocation, risk tolerance and constraints. The notes also include a compliance point: all materials must be compliant with firm policies and regulatory requirements.